The California plausibility-band file in Anthropic's legal-clinic plugin states that computation-of-time rules apply to every entry. For California courts, it lists CCP § 12, which excludes the first day and includes the last; § 12a, which extends to the next court day if the deadline falls on a weekend or holiday; and § 1010.6 / § 1013, which give service-method extensions for mail, fax and electronic service. For federal courts, it lists FRCP 6(a) on calendar-day counting and weekend/holiday extension, and FRCP 6(d) on the 3-day mail extension where applicable.